**Q: Juno's retention and conversion gains with Claude: what were the numbers?**

Anthropic's case study on Juno, an AI health assistant for people with chronic illness, reports two results. Next-day retention rose 10% across 4,000 users after Juno used Claude's large context window, the amount of text the model can take in at once, to process its onboarding flow. First-conversation conversions rose 3-4% after Juno moved from Claude Sonnet to Claude Opus. The case study names those model families without giving version numbers, and both figures describe Juno's own users.